**Q: One of our devs says the company's Claude Code policy "isn't doing anything" on her laptop. What's the fastest way to check?**

Run two commands on her machine. `/status`, typed inside Claude Code, tells you which managed source Claude Code selected. A managed source is one of the places an organization delivers managed settings from, such as a `managed-settings.json` file, an MDM policy or server-managed settings. `claude doctor` covers the other half: it lists what Claude Code dropped from the policy. The same pair of commands works before a wide rollout, too. Deploy to one machine, confirm with `/status` and `claude doctor` that the policy landed, and then push it to the fleet.